**Q: My handler for captions being turned on reads `payload.isEnabled`, because I figured every caption event in the Zoom Video SDK for Web passes an object. Did I get that wrong?**

You did. Three caption events pass a plain boolean straight to the handler, with no payload object around it. `caption-enable` fires when captions are enabled or disabled, `caption-language-lock` fires when the language is locked or unlocked, and `caption-host-disable` fires when the host disables captions.

```typescript
client.on('caption-enable', (isEnabled: boolean) => {});
client.on('caption-language-lock', (isLocked: boolean) => {});
client.on('caption-host-disable', (isDisabled: boolean) => {});
```

Use the argument itself as the value. The other two caption events, `caption-message` and `caption-status`, do pass objects. These signatures come from the events reference in the partner-built Zoom plugin for Claude (anthropics/knowledge-work-plugins).